**Where MCP restrictions sit among Claude Code's administrative controls**

MCP (Model Context Protocol) servers connect Claude Code to outside tools, and by default anyone running Claude Code can connect any MCP server they choose. An organization can narrow that choice, and doing so is one administrative control among several. Permission rules and sandboxing belong to the same family of admin controls, so an administrator deciding what to enforce considers MCP restrictions together with them.

Enforcement rests on the way Claude Code organizes its configuration. Settings are arranged in a hierarchy of scopes, and managed settings, which administrators control, take precedence within that hierarchy. For this reason an MCP policy meant to be enforced is delivered through a managed settings source.

Two keys filter the servers that users configure. `allowedMcpServers` is the allowlist of permitted servers, and `deniedMcpServers` is the denylist of blocked ones. One route for delivering both is server-managed settings, which an administrator uses to send the lists out from the claude.ai admin console. The other managed sources for these keys are `managed-settings.json`, an MDM profile, and the registry.

Precedence has a nuance for these two lists, because either key may appear in any settings scope. A managed `allowedMcpServers` list on its own is a soft allowlist, which users can broaden in their own settings. Adding `allowManagedMcpServersOnly: true` in managed settings makes the managed allowlist the only one that applies. Even with that lock in place, users can block additional servers with `deniedMcpServers` entries in their user settings.